**Questions and answers before adopting Claude search results**

A team planning a cited-answer feature on the Claude Messages API raised these questions about `search_result` blocks, which carry retrieved text for Claude to cite.

*We deploy on more than one cloud. Is the feature available everywhere we run?*
It is stable on Microsoft Foundry, on Claude Models on Google Cloud in both the Google managed and Anthropic managed forms, on Claude Platform on AWS, on Amazon Bedrock including bedrock-runtime, and on the Claude API. It is also ZDR (zero data retention) eligible, with restrictions for Covered Models.

*Which models can we pick?*
Haiku options are `claude-haiku-4-5-20251001` and `claude-haiku-5-5`. Sonnet options are `claude-sonnet-4-6`, `claude-sonnet-5`, `claude-sonnet-5-5` and `claude-sonnet-5-6`. Opus support covers `claude-opus-4-5-20251101`, `claude-opus-4-6`, `claude-opus-4-7`, `claude-opus-4-8`, `claude-opus-5`, `claude-opus-5-5` and `claude-opus-5-6`. The list also includes `claude-mythos-preview`, `claude-mythos-5`, `claude-mythos-5-1`, `claude-mythos-5-2`, `claude-fable-5`, `claude-fable-5-1` and `claude-fable-5-2`.

*How does our Python tool hand results back?*
Import the types from `anthropic.types` and build a list of `SearchResultBlockParam` objects with `TextBlockParam` content and `citations={"enabled": True}`. Record Claude's turn, then wrap the list in a tool result. Below, `tool_use` is Claude's tool call block and `search_results` is that list:

```python
messages.append({"role": "assistant", "content": response.content})
messages.append({"role": "user", "content": [
    ToolResultBlockParam(
        type="tool_result",
        tool_use_id=tool_use.id,
        content=search_results,
    )
]})
```

A second `client.messages.create` call with the updated `messages` produces the answer.

*Can a result carry cache settings?*
Yes. Each block takes an optional `cache_control` object, such as `{"type": "ephemeral"}`.